**Stream Events URL on Google Cloud (Anthropic managed)**

On Google Cloud (Anthropic managed), the beta Stream Events endpoint of Managed Agents is reached through `claude.googleapis.com` and returns a session's events as server-sent events. The path contains the Google Cloud project, the location `global` and the workspace id. After `/invoke` comes the API path itself.

```
https://claude.googleapis.com/v1/projects/$ANTHROPIC_GOOGLE_CLOUD_PROJECT/locations/global/workspaces/$ANTHROPIC_GOOGLE_CLOUD_WORKSPACE_ID/invoke/v1/sessions/$SESSION_ID/events/stream
```